The Admin API's RBAC (role-based access control) responses lost three fields in Claude API version `2026-10-21`, and each has a replacement:

- RBAC groups stopped returning `roles`; use `role_ids`.
- RBAC group members, and the response to removing a member, stopped returning `group_id`; use `rbac_group_id`.
- RBAC roles stopped returning `name`; use `display_name`.

These changes apply to requests that send `anthropic-version: 2026-10-21`.